To test a browser extension that drafts long product reviews, a developer wants a recorded stream that ends the way a cut-off but continuable reply does. He needs the right events in the right order.

Under Resumable Messages (beta, header `resumption-2026-10-08`), a stream that pauses inside a text block finishes with four events. The last `content_block_delta` comes first, then a `content_block_stop` with `"incomplete": true`, then `message_delta`, and finally `message_stop`. The token for resuming is in `message_delta`:

```sse
event: content_block_stop
data: {"type": "content_block_stop", "index": 1, "incomplete": true}

event: message_delta
data: {"type": "message_delta", "delta": {"stop_reason": "max_tokens", "stop_sequence": null, "stop_details": {"type": "max_tokens", "resumption": {"type": "available", "token": "..."}}}, "usage": {"output_tokens": 32768}}

event: message_stop
data: {"type": "message_stop"}
```

His test should assert that the parser reads `delta.stop_details.resumption` from `message_delta`, since `message_stop` carries only its type.